**Q: API key: where does `merchant_agent_runtime` read it from, and do the tests need one?**

The default client of `merchant_agent_runtime`, the merchant agent's Messages API turn loop in Anthropic's `commerce-agents` repository, reads `ANTHROPIC_API_KEY` from the environment. A token and base URL in the environment work as an alternative. The tests run without any credentials, because they script the model with `commerce_common.testing.FakeClient`. Run them with this command:

```bash
pytest merchant-agent/runtime-messages-api/tests
```